Omar is writing a travel-booking agent on the Claude API and wants a small helper that swaps long fare-search outputs for his own short versions, without altering the original history object.

The Claude Cookbook's client-side pruning pattern in Python does this:

```python
import copy

def prune_tool_results(messages, summarize):
    """Replace each tool_result payload with the caller's own summary of it"""
    pruned = copy.deepcopy(messages)
    for m in pruned:
        if m["role"] == "user" and isinstance(m["content"], list):
            for block in m["content"]:
                if block.get("type") == "tool_result":
                    block["content"] = summarize(block["content"])
    return pruned
```

The function deep-copies the messages array, looks in user messages whose content is a list, finds each block with `type` `"tool_result"`, and replaces its `content` with the output of `summarize`. Omar supplies that function, so it can return small results unchanged. On models with a preserved thinking check, he must also drop the thinking blocks after the edited result, or the request can be rejected.